Which measurements matter for this flow, and does any of them have a limit that the product cannot exceed? Those two questions come at the start of deciding how to grade an eval of a Claude app. An owner whose app "must answer in under 10 s" has a hard product ceiling, which makes latency relevant. An owner of a tool-using flow may care about tool-call count. The answers determine which side-channel metrics, the per-case measurements other than output quality, are picked.